A net clearing account residual of $0 is the result expected from repricing swaps under ASC 845 in TRES Finance, and the user is shown that residual, before and after, ahead of execution. It appears among a set of aggregate figures that also covers how many transactions are affected, how much outflow fiat there is in total, what inflow fiat totals before and after the change, and how many already manually priced subtransactions will be overwritten. The instruction for Claude to display these totals comes from the preview step of the tres-asc845-swap-reprice-skill in the TRES Finance plugin for Claude Code.